Keeping a personal record of what a previous AI assistant remembered is possible while migrating to Claude. Besides getting the memories as text to paste into Claude's memory import flow, a user can request them as a file to save. This works only when that other service is able to generate files, and the format to ask for is Markdown.